On Docker Compose, writing `serve: false` under `risk_detection` in the settings file may not be enough to disable risk detection, which checks agent sessions for risks in self-hosted Claude Managed Agents. An entry in `.env` takes precedence over the file if it exists. The fix is to remove that entry and then carry out the Docker Compose restart step. The line to delete is `CMA_RISK_DETECTION__SERVE`.